Naming `claude-opus-4-8` as the fallback is outside what two Sonnet models allow. When the requested model is `claude-sonnet-5-5`, the sole permitted name is `claude-sonnet-5`. When it is `claude-sonnet-5-6`, the choice is limited to `claude-sonnet-5` and `claude-sonnet-5-5`. These limits belong to the array form of server-side refusal fallbacks, where the request lists which models may serve it after a decline. The Anthropic C# SDK sets that list through `Fallbacks` on the beta messages call with the `server-side-fallback-2026-07-01` beta, on the Claude API or Claude Models on Google Cloud (Anthropic managed).